**Q: I have a Claude cloud session with auto-fix on for my pull request, and I figured PR Steward could run alongside it. I commented `@claude steward` and it didn't start. Can't they share?**

No. Claude Code's PR Steward doesn't start on a GitHub pull request that another Claude session in your Claude organization is already watching, and a cloud session with auto-fix on is an example of such a session.

To hand the pull request to PR Steward, turn off auto-fix in that cloud session, then comment `@claude steward` again. The rule covers sessions across your Claude organization, so the session that's watching may not be one that you started. After the new comment, look for the `claude-pr-steward-watching` label on the pull request.